**Q: For an agent that runs an hour or more, why give it a plain filesystem rather than only purpose-built tools?**

One reason is memory. Anthropic's July 22, 2026 article on Outtake's Recon Agent, an autonomous cyber investigator built with Claude Code and the Claude Agent SDK, says a filesystem enables memory that survives compaction. Flexibility is the second reason. Builders typically hand agents very specific, nuanced tools, but the article says a filesystem combined with the ability to write, read and run code helps the agent respond to obstacles. The workload makes both points relevant: Recon Agent sessions run a median of 16 minutes, routinely stretch to an hour and beyond, and the longest at the time of the article lasted two hours.